A `ValueError` at startup that names a setting can appear when the computer-use-best-practices demo from anthropics/claude-quickstarts is pointed at Vertex or Bedrock, that is, whenever `provider != "anthropic"`. There are two ways forward: change the named setting to `False`, or move to the first-party provider. The error is triggered by either of two beta features that the README describes as available only on the first-party API, namely server-side autocompaction and the advisor tool.